To learn how one Claude model's behavior should change your prompt, begin with that model's own prompting guide and move to the general techniques afterward. Opus users have guides for Claude Opus 4.8, 5, 5.5 and 5.6. Sonnet users have them for Claude Sonnet 5, 5.5 and 5.6, and Haiku users for Claude Haiku 5.5. Anyone prompting Claude Mythos 5, 5.1 or 5.2 uses the guide of the same-numbered Fable model: "Prompting Claude Fable 5", "Prompting Claude Fable 5.1" or "Prompting Claude Fable 5.2".